**A letter to a new teammate on our Claude-based invoice reader**

Welcome. Here is what you should know before touching the region-detection code.

We use the Claude API to find things on a page. Claude can locate and label regions such as tables, form fields, chart elements and UI components, and return boxes or points for them. The same ability supports OCR pipelines, form extraction, chart parsing and UI element location. We want JSON instead of sentences, so we define a schema with structured outputs, which holds an `[x1, y1, x2, y2]` array for each detected element.

Read those numbers carefully. The origin `(0, 0)` sits at the top-left, x increases toward the right, and y increases downward. They are pixel positions in the image Claude processes, meaning our upload after Claude has resized it to suit the model's native resolution. They match our file only when no resize happened, when we resized it to that size first, or when we rescale the results.

Many invoices arrive as PDFs. We don't send those through PDF support for coordinate work, since the server rasterizes pages at dimensions we can't set and the returned positions can't be mapped reliably to the page. We rasterize each page ourselves and pre-resize it.

Fine print is the weak spot, because downscaling costs small elements precision. For a tiny field, cut out the surrounding region, send that crop, and add the crop's origin to whatever comes back. A model on the high-resolution tier is the other option.

Finally, Claude's spatial reasoning has limits. Draw the boxes on a handful of pages and look at them before you launch a large run.